A weakness found in a losing skill may be incidental rather than the real cause of its worse output, so an analyst of a blind skill comparison has to check causation. The same analyst should rank suggestions by how likely each change was to alter the outcome, ask whether a fix would also help on other evals, and describe what happened without editorializing. Those four instructions appear in the guidelines for the Post-hoc Analyzer, defined in `agents/analyzer.md` of Anthropic's skill-creator plugin.